**Prefix check vs. model check: which one produces `model_binding_mismatch`?**

The model check. Under Claude's preserved thinking, each thinking block's `signature` records the model that produced it. On replay, the API first asks whether the current model reads blocks from that producer (the model check), and only afterward whether the preceding conversation is unchanged (the prefix check).

`model_binding_mismatch` means that the first question failed: the conversation reached a model that cannot read its earlier thinking. A downgrade, a route to a cheaper model and a fallback are the ways this happens. Unlike breaks caused by history edits, it arrives with no `pattern` value and no header. The model check also has no error setting, so the unreadable block is dropped and the request isn't rejected.